**Q: single-agent-loop-kit merge results: what happens on "holds" versus "unclear"?**

In step 2 of Anthropic's single-agent-loop-kit, Claude recommends and the person makes the call. If the merge of two subagents holds, Claude recommends keeping it. Once it is kept, the old pair's code and prompts are deleted, and the merged agent gets a row in the inventory and a verdict of its own.

"Unclear" has a specific meaning: worse by a single rep (one repeated run of a task) on a task the merge should not touch, with no cause in the trace. In that case Claude recommends more reps, as "When a result is unclear" in `SKILL.md` describes.